The bucket has gone quiet. A developer of a restaurant-ordering assistant moved every Claude workspace off the team's Google Cloud bucket, listed it repeatedly, and saw nothing new. Cutting Anthropic's permissions seems like the obvious next click.

A quiet bucket is still in use. With customer-owned storage for Enterprise Frontier Safeguards (EFS), in beta on Claude Platform, the bucket holds Sealed Safety Data, and Anthropic needs its access even after it stops writing. It still has to read what's stored and delete what has expired.

The go-ahead comes from the Anthropic account team. Stop any pipeline from applying the Terraform setup file, since an apply would create the grants again, then talk to the team and wait for their answer. Remove Anthropic's grants only once they confirm that Anthropic has stopped using the bucket. The **Draining** status in the Claude Console doesn't replace that confirmation.